A security researcher working in Claude Code's vim mode wanted one key to dismiss Claude's questions. He chose the plain letter X and bound it to `select:cancel`. In the `Other` row, where he types his own answer, the key never closes the question.

The choice of key is the problem. A bare letter or digit goes to the `Other` row and does not reach the bindings. The key for one-press cancelling should be pressed with Ctrl or Alt. This version of `~/.claude/keybindings.json` uses Ctrl+Q:

```json
{
  "bindings": [
    {
      "context": "Select",
      "bindings": {
        "ctrl+q": "select:cancel"
      }
    }
  ]
}
```

Once saved, Ctrl+Q closes a question where one option is selected, in INSERT or NORMAL mode. It does not cancel in screen reader mode or in questions that allow several selections, where Escape is still the way to cancel.